**Leftover tool calls in a `schema_enforcement_failed` response**

`schema_enforcement_failed`, a Claude API stop reason on models later than Claude 5.5, doesn't always strip a response of tool calls. The strict tool call (from a tool marked `strict: true`) that misses its schema is omitted along with every call that follows, while calls before it can remain. Run none of them. The tool runner in the Python and TypeScript SDKs, a helper that executes tool calls, doesn't run the remaining ones, with some exceptions.